**The `evaluated_permission` field on tool-call events (Managed Agents, Rust SDK)**

`evaluated_permission` is an optional field on `AgentToolUse`, `AgentMcpToolUse` and `AgentCustomToolUse` events in Claude Managed Agents (beta). Its type is `BetaManagedAgentsAgentEvaluatedPermission`, with the values `Allow`, `Ask` and `Deny`. A call marked `Ask` waits until the client sends a `user_tool_confirmation`. That decision should come from a person or from a rule you wrote. Deny when nobody is watching the run, and never allow every paused call.

```rust
use anthropic::types::beta::sessions::events::BetaManagedAgentsAgentEvaluatedPermission as Permission;

let waiting = call.evaluated_permission == Some(Permission::Ask);
```